A team moving a chat service from one kind of Claude API compaction to the other has to change its history code. If the old messages were left in place with the summary behind them and the API discarded them, the team was using threshold compaction. Once the team requests summaries itself with `"compaction": {"type": "summarize"}`, it must remove precisely the messages it sent and lead `messages` with the returned `compaction` block. That second arrangement is on-demand compaction, in beta under the header `compact-2026-09-04`.